A Zoom meeting that fills the whole browser page and reports results through callbacks is running on the Client View of the Zoom Meeting SDK for Web, driven by one global singleton named `ZoomMtg`. A meeting placed inside a container of the developer's choosing, with calls that return Promises, is running on Component View instead. In that case the code works with an instance obtained from `ZoomMtgEmbedded.createClient()` rather than with a global object.